**Does the tool use course only teach tools I write myself?**

*I've written plenty of custom tools. I figured the Claude Academy course on the Messages API would be nothing but that. Am I wrong?*

Yes, it goes further. "Tool use with the Messages API" on Claude Academy has a group called "Tools Anthropic provides", with one lesson for each of three tools:

- **Code execution**, where Claude runs the code it writes: "Code execution: Claude runs the code it writes".
- **Web search**, for answers drawn from sites you trust: "Web search: Answers from the sites you trust".
- **Computer use**, for automating desktop software that lacks an API: "Computer use: Automate desktop software with no API".

This group comes third in the course, after the lessons on parallel and streamed calls.